When Claude works on a Zoom integration with the partner-built Zoom plugin from anthropics/knowledge-work-plugins, the preferred starting point is one of the plugin's workflow skills. Details about verifying webhooks, subscribing to events and delivery come afterwards, from a file that serves as background reference on how Zoom delivers events over HTTP. That file is the `setup-zoom-webhooks` skill, and its own opening instruction reads: "Prefer workflow skills first, then use this file for verification, subscription, and delivery details."